**Q: What is Jotform Sign in the Claude marketplace? I saw the name and wasn't sure if it's a form builder or something for signatures.**

It's for signatures. Jotform Sign is a plugin listed in the Claude marketplace, and its purpose is to let you create, share, and edit e-signature documents right inside Claude. An e-signature document is one that people sign electronically, such as an agreement or a consent form. The listing sums it up in one line: "Create, share, and edit e-signature documents right inside Claude." Forms do come into it, since a form is one of the signable documents the plugin can generate. The listing page has an "Add to Claude" button for adding it.